The `role` parameter is a listed failure point in the funding-digest skill of the partner-built S&P Global plugin (anthropics/financial-services). When a funding query made from the investor's perspective returns empty, the skill says to verify that the role is `company_investing_in_round_of_funding` rather than `company_raising_funds`. The reverse check applies as well: a query about a company raising money needs `company_raising_funds`, not the investor value.